Reviewing how the product is used and then suggesting updates to its own context is one way Agemo's CodeWords automation platform improves itself, Anthropic's case study on the product said. The study also described continuous learning that takes place while new workflows are orchestrated and code is generated to CodeWords' rules and standards. It ascribed that learning to the platform's Claude-powered AI workflow builder, Cody.